Claude API access is paid: Anthropic offers no free tier for the API and no trial that a developer can activate alone (a self-serve trial). A newly created account also comes with no free credits. Credits can be bought in the Claude Console, with a $5 USD minimum, or claimed from the monthly API credits included in a Claude Max, Ultra, or Team plan. Organizations evaluating the API for enterprise use can ask sales about a trial.